**Q:** Got tested wording for nudging Claude's reasoning up or down across a whole conversation? I picked an effort level and it's close, but not quite right.

**A:** Put a line in the system prompt, where it steers adaptive thinking on every turn. For more thinking from a supported model such as Claude Opus 5.6:

```text
This task involves multistep reasoning. Think carefully before responding.
```

For less:

```text
Thinking adds latency and should only be used when it will meaningfully improve answer quality, typically for problems that require multistep reasoning. When in doubt, respond directly.
```

Asking for less thinking can lower quality on tasks that need it. Claude Sonnet 5.6 is a special case: requesting direct answers can cause mistakes in multistep calculations, so use the system prompt text from its prompting guide instead.